Code that reads the result of a Claude Tag workspace update finds `workspace_id` nested under `slack`, and sees `"slack_workspace"` as the value of `type`. Alongside those two fields, the top level has `id`, `created_at`, `updated_at`, `settings` and `sources`. This is the layout of the example 200 response from Update Slack Workspace, the Claude API's beta endpoint at `POST /v1/organizations/claude_tag/slack_workspaces/{id}`.

```json
"slack": {
  "workspace_id": "workspace_id"
},
"type": "slack_workspace"
```